**Welcome note for an engineer joining an EFS project on Google Cloud**

You will be working with Enterprise Frontier Safeguards (EFS), a beta offering, on Google Cloud's Agent Platform. A few points will save you time in your first week.

Start with where the data goes. For the prompts and responses that EFS covers, encrypted copies are written to Cloud Storage buckets that belong to our own Google Cloud project. Coverage is narrower than "everything we send to Claude": only the endpoints and models listed in the setup guide from our Anthropic account team are included, and batch prediction is left out. Traffic that includes protected health information (PHI) must never use EFS.

Configuration happens somewhere you might not expect. The buckets, and any Cloud KMS keys (keys are optional), are set through the data controls API. That API is also in beta, and you call it on the Claude API, so searching Agent Platform for it leads nowhere. Setting a bucket is also not the last step. EFS ignores the bucket until the project has been opted in, and the setup guide describes how to do that.

For reading material, use Google's EFS documentation when you need the list of supported models or the enrollment steps. Be careful with Anthropic's other EFS pages, because they are written about the Claude Console. Questions on storage, keys, Transcripts or Safety Cases for our Google Cloud setup go to the Anthropic account team.

One more boundary comes up in architecture discussions. Access Transparency does not extend to requests sent to Claude Models on Google Cloud (Google managed), so leave it out when you describe what applies to those requests.